A trade journalist covering workplace training needs to report how large an AI education company expected to grow, without overstating what it had already done. Anthropic's case study on Section, an AI workforce transformation company that uses Claude, gives two targets. At the time of the case study, Section planned to upskill 100,000 employees on AI that year and one million employees the following year. Both numbers were plans rather than results, so the journalist should write that Section planned or aimed to reach them and tie the figures to the period of the case study.